**Controlling approval for individual connector tools**

Approval rules for a Claude connector don't have to be identical across all of its tools, which are the actions it lets Claude perform in an outside service. A rule can cover a whole group of tools or just one. To be asked even while Claude is in **Auto** mode, pick **Always ask**, an option that some accounts lack. The other choices are **Always allow**, **Needs approval**, and **Blocked**. All of them are on the connector's page (opened from claude.ai/customize/connectors/yours) under **Tool permissions**.